**I named our deploy role `anthropic-efs-terraform` to keep things tidy, and now it's refused by the S3 bucket we use for Claude's Enterprise Frontier Safeguards. What did I hit?**

The Enterprise Frontier Safeguards (EFS) bucket policy denies `s3:*` to any IAM role named `anthropic-efs-*` unless three things hold: the role is in the bucket's own AWS account, has no path, and matches `anthropic-efs-<role_digest>-*`. The `role_digest` is 20 characters that the Terraform setup file derives from `organization_id`, `user_profile_id` and `bucket_name`.

Two statements enforce this. `OnlyThisStacksAnthropicRoles` refuses roles with that prefix that don't fit the account and digest pattern, and `NoAnthropicRoleUnderAPath` refuses such names under an IAM path. For any role of yours that needs the bucket, including the one that runs Terraform, keep `anthropic-efs-` out of its name and path.